Searching the source of a veterinary clinic's reminder system turns up no AWS region at all, in either its C# API or its Ruby worker. The new maintainer wants to know where the Claude calls are being sent.

The answer is in the environment. On Amazon Bedrock's `bedrock-runtime` endpoint, these two Anthropic clients resolve their region from the `AWS_REGION` variable:

```csharp
AnthropicBedrockClient client = new(
    await AnthropicBedrockCredentialsHelper.FromEnv()
    ?? throw new InvalidOperationException("AWS credentials not configured.")
);
```

```ruby
client = Anthropic::BedrockClient.new
```

That matters once the model ID has a regional prefix, which routes traffic through one geography. For Claude Opus 4.6 as `us.anthropic.claude-opus-4-6-v1`, `AWS_REGION` must hold a region that `us.` covers, such as `us-west-2`. In Ruby, the region can be stated in code instead with `Anthropic::BedrockClient.new(aws_region: "us-west-2")`.